The owner of a software firm in Osaka has more client work than engineers and has failed to fill open roles for months. She asks whether any company in Japan has handled a lasting shortage of developers in some way other than hiring.

Classmethod, a Japanese cloud integrator, is one documented case. It adopted Claude Code, an AI agentic coding tool with a command-line interface, for AI-driven development, with the aim of overcoming chronic engineering labor shortages. According to Anthropic's customer story, Classmethod achieved up to 10x productivity gains. The words "up to" mark that figure as the highest result, so she should not read it as an average.

As for method, Classmethod integrated Claude Code across its coding workflows, from initial implementation to final review, where it generated logic, helped developers understand existing code and created test suites.